**Q: I'm putting together my first Claude Code plugin. Where do I tell it what it's called, and can I give it a version number?**

Both go in the manifest, a JSON file inside the plugin's directory at this path:

```
.claude-plugin/plugin.json
```

The manifest gives the plugin its name. It can also add a version, a description, and other metadata. A Claude Code plugin usually has a manifest alongside its components, which are the skills, agents, hooks, and MCP servers it adds. The name you choose shows up when people use the plugin: in a plugin named `my-plugin`, a skill stored at `skills/review/SKILL.md` runs as the command `/my-plugin:review`.